Marco builds a Model Context Protocol (MCP) server that researches flight options. He wants it to search, read results and search again over several steps, using the model of whichever client connects.

MCP sampling, where a server asks the client for a model completion through `sampling/createMessage`, fits this goal. The proposal SEP-1577, created on 2025-09-30, introduced two params for it: `tools`, holding tool definitions with JSON schemas, and `toolChoice`.

```typescript
interface CreateMessageRequest {
  method: "sampling/createMessage";
  params: {
    // ...
    messages: SamplingMessage[];
    tools?: Tool[];
    toolChoice?: ToolChoice;
  };
}
```

With these params, Marco's server runs its own agentic loop on the client's tokens, still under the user's supervision. The client must declare the `sampling.tools` capability. SEP-1577 is a historical record, so Marco checks the current MCP specification for the binding rules.